**I've done logistics integrations for years and mostly think at the container level. Someone told me that more than half of the tools in Claude's Terminal49 plugin deal with containers. Does that hold up?**

It does. Terminal49, the ocean shipment and container tracking plugin in the Claude marketplace, lists 13 tools, and seven of them are container tools: `get_container`, `get_container_route`, `get_container_transport_events`, `list_containers`, `search_container`, `track_container` and `summarize_containers`. Each of the seven has "container" or "containers" in its name. Two of them, `get_container_route` and `get_container_transport_events`, name the routes and transport events that the Terminal49 listing says the plugin helps users inspect.